# Decision Guide: Option A or Option B in the "Picking the Right Model" Sweep

The live exercise of the Code with Claude workshop "Picking the Right Model" is a sweep, which runs one evaluation suite (eval) across models, extended thinking and effort. It uses the Claude Code skill `eval-audit-and-sweep`, and there are two ways in. The choice depends on whether you brought an eval.

**Choose Option A if you have your own eval.** Either copy `.claude/skills/eval-audit-and-sweep/` into the eval's repo, or start Claude Code from the workshop folder and `--add-dir` your eval. The suggested prompt has Claude skip the audit, locate the eval entrypoint and patch in the thinking and effort knobs. Claude is asked to confirm the model list and trial count with you, and then to run the full grid and generate the plots.

**Choose Option B if you have no eval handy.** Sierra's tau2-bench, in its airline domain, serves as the stand-in. Claude Code installs it by reading and following `TAU_BENCH_SETUP.md`. After the smoke test passes, you `cd tau2-bench`, open Claude Code there and ask the skill to skip the audit and sweep taubench airline. For the sake of time, this run covers 20 of the benchmark's 50 tasks. The subset is difficulty-stratified, ranked by Haiku baseline pass rate across 3 trials.

| | Option A | Option B |
|---|---|---|
| Eval | Your own | tau2-bench airline, 20-task subset |
| Claude Code | Required | Required |
| `ANTHROPIC_API_KEY` | Required | Required |
| Python 3.12 or 3.13 and `git` | Not listed | Required |
| Audit during the live exercise | Skipped | Skipped |